**Why did my invitee land on that seat tier?**

*I invited an engineer to Claude Enterprise with the Admin API and wanted a higher tier for them. Which field did I forget?*

You didn't forget one. The create-invite endpoint, `POST /v1/organizations/invites`, takes no seat or tier parameter, so the caller cannot pick. When your organization's plan draws members from a finite pool of purchased seats, the seat is assigned automatically from the lowest tier that has availability. A higher tier is used only when the lower ones have no availability. If no seat is free at all, the request fails with a 400 error rather than purchasing a seat.